**Federation issuers and federation rules compared**

The Claude API manages workload identity federation (WIF) partly through two parallel resources, federation issuers and federation rules. Both live under `/v1/organizations/`, and both offer create, list, get, update and archive. The table sets the first four operations side by side.

| Operation | Federation issuer | Federation rule |
|---|---|---|
| Create | `POST /v1/organizations/federation_issuers` | `POST /v1/organizations/federation_rules` |
| List | `GET /v1/organizations/federation_issuers` | `GET /v1/organizations/federation_rules` |
| Get | `GET /v1/organizations/federation_issuers/{federation_issuer_id}` | `GET /v1/organizations/federation_rules/{federation_rule_id}` |
| Update | `POST /v1/organizations/federation_issuers/{federation_issuer_id}` | `POST /v1/organizations/federation_rules/{federation_rule_id}` |

Two patterns hold in both columns. On the path with no identifier, POST creates a resource and GET lists the resources. On the path that ends in an identifier, GET retrieves that one resource and POST updates it. A POST request therefore means create or update depending on whether `federation_issuer_id` or `federation_rule_id` follows the collection name.

Credentials do not differ either. Every call in the table needs an OAuth access token carrying the `org:admin` scope, and an Admin API key is not accepted in its place.

Where the two resources part is in what sits beneath them. Federation rules have an additional group of endpoints for their workspaces, which offers three operations (add, list and remove) rather than five. Federation issuers have no matching workspace group among the Federation endpoints.